**Inherited a dotfiles setup. Could it interfere with `ant auth login`?**

*I copied a teammate's shell config, which exports a pile of variables. Then I signed in to the Claude API with the `ant` CLI. Is there any chance something in that config gets used in place of my sign-in?*

There is. An environment variable can override the login that `ant auth login` created, so a successful sign-in doesn't guarantee that it is the credential in effect. Check from the same shell that loads those exports:

```bash
ant auth status
```

If an environment variable is overriding your login, this command prints a warning about it. It also shows the organization and workspace you're logged in to. The complete order of credential sources is covered under Credential precedence in the Claude Platform docs.